**Screenshots inside old tool results: how to get rid of them**

A browsing agent returns a screenshot with each tool result, and by turn forty the early ones are no longer useful. Stripping them out in the agent's own code would invalidate the thinking that followed them on a Claude model with preserved thinking. The API can do the clearing instead, for the results and for any images they hold. That feature is context editing, in beta: add `context_management` to the request, give it an edit whose type is `clear_tool_uses_20250919`, and send the beta header `context-management-2025-06-27`.